L'Oréal began its generative AI journey in 2023, after years spent developing and deploying traditional AI applications. According to the Claude customer case study on the company, L'Oréal needed to democratize AI capabilities across its global workforce while maintaining security, governance and business value. One key challenge concerned data: employees had to be able to access and analyze it without technical expertise and without a custom dashboard being developed for each inquiry.